**Was prefill pulled from every Claude model at once? And what was the thinking behind dropping it?**

It wasn't removed everywhere. Prefill, meaning a partial assistant message that Claude picks up and continues, still works on Claude models earlier than the 4.6 generation. The cutoff begins with Claude 4.6 models and Claude Mythos Preview, which no longer support a prefilled response on the last assistant turn and return a 400 error when they receive one.

As for the reasoning, model intelligence and instruction following have advanced far enough that most of the jobs prefill did no longer require it. Note the word "most": you still have to migrate each use. Formatting, preambles, refusals, continuations and context reminders each have a replacement, such as direct instructions, structured outputs or tool calling.